**MCP Apps host**

An MCP Apps host is a client that can render an MCP App, the interactive UI (a chart or map, for example) that an MCP server provides for a tool. The Claude desktop app is one such host. Without one, the UI doesn't appear. Claude Code is not a rendering host: it calls the same tool as text and displays no interface, so it can confirm that the tool runs but can't show how the UI looks.